A connector developer who wants Claude to sign in an organization's users without OAuth consent screens starts at the authorization server, which must accept and validate identity assertions (signed JWTs). Customer administrators then need a way to register an issuer that they trust. Express admin setup is a recommended addition. Testing comes next, followed by a declaration of support on the directory listing; only Verified listings get marked. Together these steps add auto-connect, also known as Enterprise Managed Auth, for Claude Team and Enterprise customers.